**Item counts allowed in a Claude Tag `match` object**

The `match` object of a Claude Tag domain entry selects which requests the entry allows or blocks, using lists such as `ports`, `methods`, and `path_patterns`. Each list sent there has to hold from 1 to 100 items. Zero items is too few and anything above 100 is too many. In both cases the beta Claude Tag API, which only Claude Enterprise organizations can use, returns `400`, and the response includes no error code.